Claude Tag's reply mode determines how Claude takes part in a Slack channel, and once stored it can't be cleared. The Claude Tag API (beta, available to Claude Enterprise organizations only) answers `400` to a request that clears a stored reply mode. For a sync from version control, the rule follows directly: include the reply mode in a request only when the configuration declares one. If the configuration says nothing about it, leave the setting out, and the channel keeps its current value.